**Answering both weather lookups before the model replies**

A user asks "What's the weather like in Paris and London?" and the assistant message requests the `get_weather` tool twice. In Model Context Protocol (MCP) sampling, the valid next step is one user message holding both results: "18°C, partly cloudy" for `call_abc123` and "15°C, rainy" for `call_def456`. The assistant's text comparison comes after that. Supplying only the Paris result leaves `call_def456` unresolved and makes the sequence invalid. As of MCP version 2026-07-28, sampling (LLM generation requested by a server through its client) is deprecated. New code SHOULD NOT use it, and existing code SHOULD call provider APIs directly.